**One second for labels, and what the server hears otherwise (Inference hooks)**

One second is how long Anthropic waits for Microsoft Purview labels on an upload covered by an Inference hooks file check (beta, Claude Enterprise). A read that runs past it is reported to the AI security server like this, in the `sensitivity_labels` object of the upload request (the file frame):

```json
{"type": "not_checked", "reason": "time_limit"}
```

The same type covers an upload route that reads no labels, given as `not_supported`. It also covers a read that went wrong, was skipped by Anthropic, or returned an answer Anthropic couldn't rely on, all given as `failed`.